An estate agency's app lets a buyer steer the camera that an agent has set up in a house. The developer has the steering working and now needs a "Done looking" button that hands the camera back.

In the Zoom Meeting SDK, the object that moves a remote participant's PTZ (Pan-Tilt-Zoom) camera is `IMeetingCameraHelper`, and the same object releases it. The Zoom plugin's Windows Meeting SDK guide shows that an app which has finished controlling the camera calls `GiveUpControlRemoteCamera()` on that helper, with no arguments:

```cpp
// When done controlling
cameraHelper->GiveUpControlRemoteCamera();
```

Here `cameraHelper` is the pointer returned earlier by `GetMeetingCameraHelper(targetUserId)` for the agent's user ID. The call is the counterpart of `RequestControlRemoteCamera()`, which asks for control. On the camera owner's side, the guide's `onCameraControlRequestReceived` callback handles the request type `CameraControlRequestType_GiveUpControl`, which means that a user released control of the camera.